A change to a Claude Code artifact might be a revised prompt, SKILL.md file, subagent definition, MCP/settings config, hook or agent flow, or even a full `pipeline.md` file. Each of these can be entered as a candidate in a tournament that gates the change. The Vouch plugin in the Claude marketplace provides that tournament gate under the name `vouch-promote`.